Three operations on a single file are all that cancelling a Ralph loop in Claude Code involves: checking that `.claude/ralph-loop.local.md` exists, reading it and removing it. The tool permissions for the job match those operations one for one:

```yaml
allowed-tools: ["Bash(test -f .claude/ralph-loop.local.md:*)", "Bash(rm .claude/ralph-loop.local.md)", "Read(.claude/ralph-loop.local.md)"]
hide-from-slash-command-tool: "true"
```

These two lines, including the `hide-from-slash-command-tool: "true"` setting, appear in the frontmatter of `cancel-ralph.md` in the Ralph Loop plugin.